**Design note: tracing a flagged message to its sender**

Reviewers need to know who sent a flagged message and from where. In Enterprise Frontier Safeguards (beta), that information is in the Transcript, a JSON copy of one message whose location the Safety Case file gives in `object_key`. This Python helper extracts it:

```python
def attribution(transcript: dict) -> dict:
    request = transcript["request"]
    sender = (request.get("metadata") or {}).get("user_id")
    from_agent = request.get("model") == "claude-managed-agents"
    return {
        "message_id": transcript["id"],
        "recorded_at": transcript["request_time"],
        "source": transcript["source"],
        "organization": transcript["organization_uuid"],
        "workspace": transcript["workspace_uuid"],
        "session_id": sender if from_agent else None,
        "user_id": None if from_agent else sender,
    }
```

**The sender has two meanings.** `request` follows the Messages API's format and includes the `metadata` parameter that the application sent, where `user_id` lives. For a message from a Claude Managed Agents session, that slot carries the session's `sesn_...` ID and not the application's user ID, so the helper stores it in a separate column. Such a Transcript has `request.model` equal to `claude-managed-agents` and a `null` `response`.

**The workspace column holds a UUID.** `workspace_uuid` isn't the `wrkspc_` ID, so a lookup keyed on `wrkspc_` values won't match it. The value is `null` when the message names no workspace.

**Message content is left alone.** For Managed Agents, `request.messages` is placeholder text whose wording can change, and code shouldn't parse it. Other Transcripts aren't exact copies either: Anthropic redacts MCP server tokens and strips thinking blocks, and an image or a document can show up as a placeholder. `response` can be `null`, so the helper doesn't rely on it.

`request_time` is when Anthropic recorded the message. The remaining field, `schema_version`, identifies the format's version.